Devon, a data engineer at a utility company, needs a small Python function that cuts long maintenance logs into fixed-length pieces, with each piece repeating a little of the previous one. The pieces will be retrieved into prompts for Claude on Vertex AI as part of a RAG (Retrieval Augmented Generation) pipeline.

Character-based chunking with overlap does this:

```python
def chunk_by_char(text, chunk_size=150, chunk_overlap=20):
    chunks = []
    start_idx = 0
    while start_idx < len(text):
        end_idx = min(start_idx + chunk_size, len(text))
        chunk_text = text[start_idx:end_idx]
        chunks.append(chunk_text)
        start_idx = (
            end_idx - chunk_overlap if end_idx < len(text) else len(text)
        )
    return chunks
```

The loop runs while text remains. `min` keeps `end_idx` from passing the end of the text, and each slice is appended to `chunks`. If more text follows, `start_idx` steps back by `chunk_overlap` from `end_idx`, which creates the shared characters. Otherwise it moves to `len(text)` and the loop ends.